A travel-booking agent built on Claude sometimes skips a hotel lookup. The developer traces it to long turns that arrive over several responses: her code runs only the tool calls found in the latest one.

The agent uses Resumable Messages, the Claude API beta (header `resumption-2026-10-08`) in which one turn can pause and resume across multiple responses. When a response has no `available` token in `stop_details.resumption` and its `stop_reason` is `tool_use`, she first adds that response's `content` to the turn's `assistant` message. Then she handles client tools, the ones her application runs, for the turn as a whole. Earlier responses in the same turn can contain tool calls too, which is how the hotel lookup was missed.